An OAuth access token with the `org:admin` scope is the credential that the Claude API's beta service account workspace endpoints require for adding, listing and removing workspaces. There are two ways to get one. The first is to run this login command:

```
ant auth login --scope org:admin
```

The second is a workload identity federation (WIF) rule. Admin API keys are not an alternative, because these endpoints do not accept them.